**Reading an agent's effort level from Terraform**

To learn which effort level a Managed Agents agent on Amazon Bedrock uses, meaning how hard Claude works per inference call, a Terraform configuration should not expect a string. The five levels, `low`, `medium`, `high`, `xhigh` and `max`, each appear as their own nested read-only attribute, and the schema documentation shows no fields within any of the five. They sit under `model.effort` in the `anthropic_beta_bedrock_agent` data source of the Anthropic Terraform provider, which is beta pre-release software.

```
model.effort (Attributes): high, low, max, medium, xhigh
```